# Configuration review: a Claude Desktop third-party profile

An administrator proposed these settings for a third-party (3P) deployment running Claude Desktop v1.26832.0 (2026-08-06).

| Setting | Proposed value |
|---|---|
| `trustBootstrapLocalExec` | `true` |
| `mode` on one `allowedWorkspaceFolders` entry | `ro` |
| `coworkEgressAllowedHosts` entry | `*.corp.com:8443` |
| `updateViaUpdatesHost` | not set |

The description read: "The reference folder can't be changed, corp hosts are limited to 8443 everywhere, and we block `api.anthropic.com`."

**`trustBootstrapLocalExec`: rename suggested.** This release renamed the key `trustBootstrapDelivery`. The old spelling continued to work in existing profiles. The new name reflected wider coverage: sign-in targets along with helper scripts and connectors delivered by the bootstrap configuration server.

**`mode`: the claim is too strong.** With `ro`, Claude could read and search the folder without changing it. Cowork blocked writes and directed Claude to place modified copies in the session outputs folder. In the Code tab the mode covered only Claude's file tools, and neither Bash in the Code tab nor SSH sessions enforced it yet. The other entries, which have no `mode`, stayed read-write.

**`*.corp.com:8443`: "everywhere" is wrong.** The suffix restricted the entry to the named port for the sandbox's web fetch. Shell egress was due to follow once an updated virtual machine image shipped, and the Code tab treated the entry as its bare host with any port. Read the logs after rollout, because an invalid entry was dropped individually with a warning. Entries without a port still allowed every port.

**`updateViaUpdatesHost`: set it to `true`.** It defaulted to `false`. When enabled, the app read its update feed from `releases.claude.com`, a host with only the desktop update check and no model API, so this network could still receive updates. Installers continued to download from `downloads.claude.ai`.